Lena looks after software for a corporate development team. Before the team connects Claude to its deal workspace, she wants the full list of actions the connection exposes, by their exact names.

The Datasite plugin for Claude, which links Claude to a Datasite virtual data room for M&A deals, provides 19 tools, meaning named actions available to Claude through the plugin:

```
acceptDisclaimer
createContent
getAccessControl
getMembers
getProjectOverview
getQAStatus
grantFeatureAccess
inviteUser
listFolderContents
listProjects
listSubscriptions
manageQuestion
manageRole
searchDocuments
setupProject
updateContent
updateMembership
updatePermissions
uploadContent
```

Lena notices that several names line up with what the plugin's listing in the Claude marketplace says users can do through natural language: `inviteUser` with inviting users, `searchDocuments` with searching documents, and `getQAStatus` with tracking buyer Q&A. She copies all 19 names into her notes for the team.